Confidentiality terms sometimes sit inside a larger agreement, as with a confidentiality section in an MSA, rather than standing alone as a non-disclosure agreement. The surrounding agreement may then affect how those terms are analyzed, and Claude is told to point this out when screening them. The instruction is one of the closing notes of `/triage-nda`, the NDA pre-screening skill in the Legal plugin of Anthropic's knowledge-work-plugins repository.